**If our PostgreSQL is too old for the Claude apps gateway, it refuses to start, doesn't it? And I assume a database upgrade is the only way out?**

Neither is quite right. When the database runs a PostgreSQL version older than your gateway version supports, the Claude apps gateway logs `Postgres <version> is below the supported floor` and keeps running. A gateway that's up can therefore still be sitting on an unsupported database, so look for that line in the log.

Upgrading the database is the general fix. On PostgreSQL 11, 12, or 13 you have a second option, which is to upgrade the gateway so that the PostgreSQL requirement is met.